An engineering manager at a ticketing company notices that his two senior reviewers spend much of their time catching simple bugs in pull requests. His stopgap is asking authors to paste their diffs into an AI tool before requesting review, which about half of them forget to do. Code Review, a Claude Code integration, replaces that habit with automatic review on every pull request. Because it reviews each PR automatically, no author has to remember to ask. Its purpose is catching bugs before human review, so his senior engineers still review the code, after the automatic pass. If he also wants issue triage or scheduled maintenance, those belong to a different Claude Code integration, GitHub Actions, which runs Claude in the CI pipeline.